# Administrator briefing: Claude Code 2.1.292 and 2.1.293

This briefing collects the changes in two Claude Code releases that concern people who run the tool for an organization.

**Startup for Team and Enterprise organizations (2.1.293).** Policy and managed settings were fetched earlier in startup, and a request that stalled was retried after 3 seconds.

**Skill syncing (2.1.293).** While no session is in use, the check for changes to claude.ai skills moved from every 10 minutes to about every 40.

**Telemetry volume (2.1.293).** OpenTelemetry logging of `claude_code.at_mention` was capped. Each time a prompt is read, it emits at most 100 agent events and 100 MCP-resource events.

**Self-hosted runner (2.1.293).** The orchestrator stopped sleeping a constant 5 seconds between polls and began sleeping 4 to 6 seconds. The stated purpose was to keep several replicas for one environment from polling at the same moment.

**Claude Tag (2.1.293).** The changelog's Claude Tag items cover Claude in Slack and its admin settings. The limit on channel rules in those settings rose from 20 to 50, both for each workspace and for the organization-wide Slack page. In announcement channels, where only admins can post, Claude was changed to join without posting its intro.

**Sandbox auto-allow (2.1.292).** When strict sandbox mode is set in user, managed or `--settings` settings, an interpreter command that carries an environment variable prefix runs without a prompt. The changelog gives this example:

```bash
FOO=bar python3 app.py
```

The condition matters: the change is described only for strict sandbox mode set in one of those three places.